# The `httpx2` Move and the Code Around the Anthropic Python SDK v1

Version 1 of the Anthropic Python SDK replaced its HTTP layer. The 0.x releases used `httpx`; v1 uses `httpx2`, an API-compatible fork maintained by the Pydantic team. Several consequences fall on the packages and exports that surround the client.

**Tools that patch `httpx`.** Tracing and mocking libraries often work by patching the `httpx` package. OpenTelemetry's `HTTPXClientInstrumentor`, Sentry's `httpx` integration, `respx`, `pytest-httpx` and `vcrpy` are examples. Since the SDK no longer goes through that package, these tools can fail silently. A single remedy covers all of them: run `httpx2.alias_httpx()` before anything else imports `httpx`. An application makes the call at the top of its entry point. Libraries should never make it on behalf of their users.

**Test suites.** Under pytest, the call has to happen before `respx`, `pytest-httpx` and the test modules load. An early plugin is the least intrusive way to arrange that:

```python
# tests/_alias_httpx.py
import httpx2

httpx2.alias_httpx()
```

```toml
# pyproject.toml
[tool.pytest.ini_options]
addopts = "-p tests._alias_httpx"
pythonpath = ["."]
```

**The `aiohttp` extra.** Both `pip install anthropic[aiohttp]` and `http_client=DefaultAioHttpClient()` behave as they did in 0.x. The difference lies in packaging: the extra has stopped installing `httpx_aiohttp`, which now ships inside the SDK.

**Removed re-exports.** `anthropic.Transport` and `anthropic.ProxiesTypes` were unused top-level aliases of `httpx` types, and v1 drops them. Code that named them should refer directly to `httpx2.BaseTransport`, `httpx2.AsyncBaseTransport` and `httpx2.Proxy`, and a proxy can also be given as a URL string.